**Code review: `FlexibleOrchestrator` and `parse_tasks()`**

Under review is Python code from the Claude Cookbook orchestrator-workers recipe of December 19, 2024, where an orchestrator LLM plans subtasks for worker LLMs.

```python
def __init__(
    self,
    orchestrator_prompt: str,
    worker_prompt: str,
    model: str = MODEL,
):
    """Initialize with prompt templates and model selection."""
    self.orchestrator_prompt = orchestrator_prompt
    self.worker_prompt = worker_prompt
    self.model = model

def _format_prompt(self, template: str, **kwargs) -> str:
    """Format a prompt template with variables."""
    try:
        return template.format(**kwargs)
    except KeyError as e:
        raise ValueError(f"Missing required prompt variable: {e}") from e
```

**Constructor.** `FlexibleOrchestrator` needs two prompts, and `model` may be omitted. Coordination belongs to a separate method, `process(task, context=None)`, which invokes the orchestrator and then the workers.

**Templates.** The prompts are templates that accept runtime variables such as `task` and `context`, which keeps the class flexible. When a placeholder has no matching value, `template.format(**kwargs)` raises `KeyError`. Converting it to a `ValueError` with the text "Missing required prompt variable" tells the caller which variable was absent.

**Parsing.** The orchestrator's plan is written in XML, chosen as a reliable, language-model-friendly format. `parse_tasks()` walks through it line by line, opens a new dictionary at each `<task>`, and records `<type>` and `<description>`. The closing tag is handled like this:

```python
elif line.startswith("</task>"):
    if "description" in current_task:
        if "type" not in current_task:
            current_task["type"] = "default"
        tasks.append(current_task)
```

The two fields are treated unequally. A task lacking a type survives under the label `"default"`, whereas a task lacking a description is never appended and so never reaches a worker.